Rosa runs an online pottery shop and suspects that something under the hood, rather than her writing, keeps her pages low in search results. She doesn't know what to check.

The `/seo-audit` skill in Anthropic's marketing plugin, kept in the GitHub repository anthropics/knowledge-work-plugins, includes a technical SEO (search engine optimization) checklist for this. It has Claude evaluate eight foundations that affect crawlability and rankings: page speed, mobile-friendliness, structured data, crawlability, broken links, HTTPS, Core Web Vitals signals, and indexation.

She installs the plugin, which is designed primarily for Cowork and also works in Claude Code:

```bash
claude plugin marketplace add anthropics/knowledge-work-plugins
claude plugin install marketing@knowledge-work-plugins
```

Then she runs `/seo-audit` with her shop's URL and chooses the "Technical SEO check" audit type. A full site audit, the default when no type is given, covers the same checklist along with everything else.